# Decision Guide: Where Does This Material Go in a Skill?

According to the skill-creator guide, kept in the plugin-dev plugin of anthropics/claude-plugins-official, a skill can give Claude four things. These are specialized workflows (multi-step procedures for specific domains), tool integrations (instructions for specific file formats or APIs), domain expertise (company-specific knowledge, schemas, business logic) and bundled resources (scripts, references and assets for complex and repetitive tasks). The questions below decide where each piece is stored.

**Is it an essential procedural instruction or workflow guidance?** Keep it in `SKILL.md`, the skill's required main file.

**Is it detailed reference material, a schema or an example?** Move it to a file in `references/`, unless it is truly core to the skill. Do not leave a copy behind, because information should live in SKILL.md or in the references files and not in both. This keeps SKILL.md lean while the detail remains discoverable without hogging the context window.

**Are those reference files longer than 10k words?** The guide's best practice for such large files is to put grep search patterns in SKILL.md.

**Is it code that is rewritten repeatedly, or a task that needs deterministic reliability?** Store it as executable code (Python, Bash, etc.) in `scripts/`. For PDF rotation tasks, the guide gives `scripts/rotate_pdf.py` as the example.

**Will it be used in Claude's output rather than loaded into context?** Place it in `assets/`. Templates, images, icons, boilerplate code, fonts and sample documents that get copied or modified all qualify, as with `assets/logo.png` or `assets/slides.pptx`. Claude can use these files without loading them into context, and they stay separate from the documentation.